**Q: Code review question. A PR prices each Claude API call as input tokens times the input rate plus output tokens times the output rate. We use prompt caching. Approve?**

Not yet. A logged `usage` object has to be priced as four token counts, and this PR handles two:

- **Regular input**, at the base input rate.
- **Cache writes**, at 1.25x input for the 5-minute cache duration or 2x for the 1-hour duration.
- **Cache reads**, at a fraction of base input. The fraction differs by model, so no single figure covers all of them.
- **Output**, at the output rate.

Ask the author to multiply each count by its own rate and add the results. The rates and multiplier values should come from the pricing page at the time they are fetched, not from anyone's memory.